**Stopping a command when the plugin is too old**

When the installed plugin is older than a distributed Claude Code slash command requires, the command can stop instead of carrying on. It takes the plugin version from plugin.json, and if that falls below the minimum it reports "Incompatible plugin version", states both the version it needs and the one found, directs the user to run `/plugin update plugin-name`, and exits. Otherwise it shows "✓ Version compatible" and continues. That flow is the version-checking template in the marketplace-considerations reference of the plugin-dev plugin's command-development skill.